After one too many 400 errors, the author of a Rust service that digitizes aircraft maintenance logs wrote a script that deletes rejected rules from a JSON schema file and pastes them into the prompt as sentences. The service sends that schema to `claude-opus-5-6` on the Claude API.

The feature in use is structured outputs, which makes Claude's response follow a JSON schema sent with the request, and the SDKs come with helpers that transform schemas for it. In the Rust SDK, `anthropic::json_schema::transform()` takes over the script's job: it moves constraints that the API doesn't support into field descriptions. The developer passes the schema through that function before sending it, and the format reaches the request through `OutputConfig::new().format(format)`.

A raw schema has to arrive clean: unsupported features return a 400 error, every object needs `additionalProperties` set to `false`, and keywords outside JSON Schema, such as OpenAPI's `nullable`, should be removed.